The Code Modernization Playbook, published by Anthropic, identifies legacy engineering practices as the root cause of three trends blocking digital transformation: decreasing developer productivity, talent acquisition and retention problems, and rising technical debt and security risks. It says that, across industries, decades-old architectural decisions continue to constrain digital transformation initiatives.